What `ant messages create` returns is the full Messages API object. In the `ant` CLI for the Claude API, the reply text appears inside a `content` block whose `type` is `text`, surrounded by the other fields:

```json
{
  "model": "claude-opus-5-6",
  "id": "msg_01YMmR5XodC5nTqMxLZMKaq6",
  "type": "message",
  "role": "assistant",
  "content": [
    {
      "type": "text",
      "text": "Hello! How are you doing today? Is there something I can help you with?"
    }
  ],
  "stop_reason": "end_turn",
  "usage": { "input_tokens": 27, "output_tokens": 20 /*, ... */ }
}
```